**Q: Half the messages in our team's coding channel are questions or vague complaints, not tickets. How do I make Claude Fable 5 tell the difference?**

Draw the line for it in the prompt. Claude Fable 5 can occasionally act without being asked, so tell it that only a request for a change calls for a change. This wording does that:

```text
When the user is describing a problem, asking a question, or thinking out loud rather than requesting a change, the deliverable is your assessment. Report your findings and stop. Don't apply a fix until they ask for one.
```

Under this instruction, a message like "the build seems slower lately" calls for Claude Fable 5 to investigate and report what it found. Editing anything waits until someone explicitly asks for the fix.